**So Lovable is basically a code generation company, and that's how its leadership pitches it?**

Its CEO rejects that label. In Anthropic's case study on Lovable, CEO and co-founder Anton Osika says, "We're not in the business of code generation." He describes the company's purpose this way: "We're in the business of unlocking new economies and empowering every human out there who wants to create something." His account of the method is that Lovable takes something super complex and tries to make it seem very, very simple. The product does turn plain-language app descriptions into production-grade software, but Osika defines the business by the people it enables to create.